In the estate-and-tax-brief skill from Anthropic's Claude for Financial Advisors plugin, tax advice and tax strategy are out of scope. The brief includes a prior-year tax look-back, and the skill describes it as reported context, not a plan. Claude is therefore told never to recommend a conversion, harvest, gifting move or filing position. It is also told never to recompute a figure that the source system reports.